A developer tuning a Claude-powered invoice extractor already knows the next fix: the prompt never states which date format to return. He wonders whether the improvement loop must still study transcripts before making such an obvious edit.

It need not. In eval hill-climbing with Claude Code, the analyzer can be skipped when the next change is already clear, either because the user named a specific fix or because the last round's result points straight at one. The session then writes `vN/change.md`, the round's record of its change, directly. When the next move is unclear, the session spawns one fresh analyzer subagent with the Claude Code Task tool, and that subagent reads training transcripts and proposes the change. The date fix therefore goes straight into `vN/change.md`, and a later, puzzling round gets an analyzer.